**Q: I'm new to the partner plugins in anthropics/financial-services. What does the LSEG plugin's `/macro-rates` command produce?**

It builds a macro and rates dashboard. The command belongs to the LSEG Financial Analytics Plugin, a partner-built plugin in Anthropic's GitHub repository anthropics/financial-services. The dashboard shows four things: key economic indicators, the yield curve with an analysis of its slope, a decomposition of real rates, and context on swap spreads. To fill those parts, `/macro-rates` draws on LSEG tools for macroeconomic data, yield curves, inflation curves, swap pricing and historical data. Its own description reads: "Build a macro and rates dashboard with economic indicators, yield curves, inflation, and swap spreads".